The owner of a small bakery stopped paying for a social-media caption tool overnight, and the tool's developer found no alert anywhere the next morning.

None was sent. With Linked billing in Claude Platform OAuth (beta, so behavior can change), a customer can unlink your app at any time on their Linked platforms page, and Anthropic doesn't tell you. Your product chooses the moment it finds out:

- **After a refusal:** find the cause of the refused request, then check whether the customer is still linked.
- **Before billing:** check when the customer starts something that bills them, such as a week of captions.
- **On a schedule:** check every customer.

The check is a back-end call to `GET /v1/user_profiles/{id}` as your app's operator service account. More frequent checks show an unlink sooner and use more requests.